An organization may want its Claude Team plan invoices to carry a name other than the one on its payment method. For Team plans bought directly on the web, each invoice takes its name and address from the payment method as it stood on the issue date. An owner can change the name for invoices not yet issued by opening Organization settings > Billing, adding or updating the payment method, and checking "Use a different name on invoices."